A developer on an eligible Claude plan whose Claude Code work counts against that plan's limits gets doubled usage from December 21, 2026 to January 3, 2027, just as in the web, desktop and mobile apps. The same developer gets no such benefit when reaching Claude or Claude Code through Microsoft Foundry, Google Cloud, Claude Platform on AWS or Amazon Bedrock. API use, usage credits and other credits are also untouched. The Holiday 2026 usage promotion follows plan limits and stops there.